**Why do people keep separate `admin` and `default` profiles in `ant`? Seems like extra ceremony to me.**

The reason is how OAuth scopes are stored. In the Anthropic CLI (`ant`), the scope set requested at `ant auth login` persists on the profile, and it rides on every token that the profile mints. A profile holding a privileged scope such as `org:admin` therefore brings that scope along even for routine Claude API calls.

Splitting the work limits this: privileged tasks go on a dedicated profile such as `admin`, and day-to-day inference stays on an unprivileged one such as `default`. Choose between them per command with a flag or an environment variable:

```sh
ant --profile default models list
ANTHROPIC_PROFILE=default ant models list
```